Tomás maintains a small open-source tool and has an idea for changing the Model Context Protocol (MCP) specification. He belongs to no MCP group and assumes he must be admitted somewhere before he can speak up. He also follows three different topics and fears he has to pick one.

Neither worry applies. Taking part in the work of an MCP working group or interest group does not require membership, and he may take part in as many groups as his time allows. One condition does affect his idea. A Specification Enhancement Proposal (SEP) needs prior discussion with the relevant working group, and that group must agree to sponsor it, before the pull request is marked ready for review. Tomás should raise the idea with the matching working group first, secure its sponsorship, and only then mark his pull request ready.